Calendly's Claude marketplace listing includes two tools for links and sharing and one for meeting locations:

```
scheduling_links-create_single_use_scheduling_link
shares-create_share
locations-list_user_meeting_locations
```

By name, the first creates a single-use scheduling link, the second creates a share, and the third lists a user's meeting locations. The listing's description says Calendly in Claude lets users share scheduling links through simple conversations.